After a staff meeting, Hannah, who holds the Owner role for her game studio's Claude Team organization, has one task on her list. The studio decided that programmers should reach their local Claude Code sessions from afar only on verified devices, and she needs to find the switch.

It is in Organization settings > Capabilities > Remote sessions. There, an Owner turns on Require trusted devices. This enables Trusted Devices, a feature for Team and Enterprise plans that was in beta when Anthropic announced it on June 25, 2026. The setting governs Remote Control in Claude Code, which members use to view or steer local sessions remotely. Once Hannah switches it on, the studio's members have to verify their device before doing either. She should also tell colleagues who have `DISABLE_TELEMETRY` or `DO_NOT_TRACK` set that they will need to unset it to use Remote Control.